Whether a developer reads the Objective-C variant or the Swift variant of the Zoom Virtual Agent iOS samples, the bridge behavior exposed is equivalent. That finding is an observation about the sample code, and it comes from the iOS reference map of the Virtual Agent skill in the partner-built Zoom plugin, found in the anthropics/knowledge-work-plugins GitHub repository at `partner-built/zoom-plugin/skills/virtual-agent/ios/references/ios-reference-map.md`.